Claude Science, the beta scientific research tools in Claude, is not HIPAA eligible and isn't covered under an organization's Business Associate Agreement (BAA). The exclusion includes the files that users add and the code that Claude runs on Anthropic's servers. An organization must keep protected health information (PHI) out of Claude Science and should give access only to members who don't use PHI in Claude.